A supplier quality engineer notices that the cheapest, most complete offer came from a shop nobody has confirmed as approved. She worries that such a strong reply will make the shop look cleared for use.

The claude-for-manufacturing plugin's supplier-bid contract keeps the two questions apart. Each supplier bid record has a required enum field, `approval_status`, with three possible values:

- `approved`
- `approved_single_source`
- `not_confirmed_approved`

The value comes from the candidate list of step 8, earlier than step 11, where the `supplier-quote-request` skill ingests a returned bid. The contract adds that the status is "Never upgraded by a good bid."

A shop listed as `not_confirmed_approved` on the candidate list therefore keeps that status on its bid record, however low its price and however fully it answered.